**Glossary of Claude Model Lifecycle Terms**

**Alias.** A short model ID, preferred wherever one exists. Claude Opus 4.5 has the alias `claude-opus-4-5`. Not every model has one: Claude Mythos Preview does not.

**Full ID.** The complete identifier of a model. For Claude Opus 4.5 it is `claude-opus-4-5-20251101`, and for Claude Mythos Preview it is `claude-mythos-preview`. Model IDs must be used exactly and never guessed, because an incorrect ID causes an API error.

**Deprecated.** The status of a model that is retiring soon. Claude Opus 4.5 is deprecated, and so is Claude Mythos Preview.

**Retirement date.** The day a deprecated model moves to retired. For Claude Opus 4.5 it is Jan 22, 2027.

**TBA.** To be announced. Claude Mythos Preview is deprecated without a published retirement date.

**Retired.** No longer available. Claude Opus 4 (`claude-opus-4-20250514`) and Claude Sonnet 4 (`claude-sonnet-4-20250514`) reached this status on Jun 15, 2026. Claude Opus 4.1 (`claude-opus-4-1-20250805`) reached it on Aug 5, 2026. The suggested replacement for Claude Opus 4, Claude Opus 4.1 and the deprecated Claude Opus 4.5 is `claude-opus-5-6`.

**Schedule scope.** The platforms on which a published status or date is valid. Every status and date in this glossary applies to the Claude API, Claude Platform on AWS, Claude Models on Google Cloud (Anthropic managed) and Microsoft Foundry. Two platforms are outside that scope and set schedules of their own: Amazon Bedrock and Claude Models on Google Cloud (Google managed). For Google Cloud, the answer thus depends on who manages the offering.